No-PHI record is the name for what Anthropic keeps when a customer confirms in the Verification Portal that an organization doesn't process protected health information (PHI). Creating or linking an organization in the portal usually includes the confirmation. For the Enterprise Frontier Safeguards (EFS) beta on Claude Platform, the record has lasting effects: the organization can't turn on HIPAA readiness, and nobody but Anthropic support can remove the record. Removal can end the organization's EFS access and make its API requests fail.